Combined with a type check and an `echo`, `resultsStream()` in the Claude PHP SDK prints the ID and stop reason of every successful request in a Claude message batch. The loop visits each result entry, the `if` admits only those whose `result->type` is `'succeeded'`, and the output line joins `customID` to the message's `stopReason`.

```php
foreach ($client->messages->batches->resultsStream($batch->id) as $entry) {
    if ($entry->result->type === 'succeeded') {
        echo $entry->customID, ': ', $entry->result->message->stopReason, "\n";
    }
}
```

Entries typed `'errored'`, `'canceled'` or `'expired'` print nothing.